**Q: How could a tool's schema be dangerous? I thought it was just a description of the data.**

A schema can contain references that a careless validator will fetch. SEP-2106, the Model Context Protocol (MCP) proposal created on 2026-01-06, warns that JSON Schema 2020-12 lets the `$ref` keyword point at an absolute URI, in addition to a JSON Pointer within the same document.

If an implementation resolves every `$ref` by issuing an HTTP request, an attacker gains a tool for server-side request forgery (SSRF, making the host send requests of the attacker's choosing) and for fetch amplification. A malicious tool definition can make the host fetch arbitrary URLs, including internal metadata endpoints or large payloads designed to exhaust resources. The proposal therefore says implementations MUST NOT automatically dereference a `$ref` that resolves to a network URI.